The `anthropic-user-profile-id` header and `billing_policy` aren't required when a request authenticates with a customer's own OAuth access token from Claude Platform Linked billing (beta). On `/v1/messages` and `/v1/chat/completions`, that token is enough to bill the customer. This Python SDK call carries neither of them and bills the token's customer:

```python
client = anthropic.Anthropic(auth_token=customer_access_token)

message = client.messages.create(
    model="claude-opus-5-6",
    max_tokens=1024,
    messages=[{"role": "user", "content": "Hello, Claude"}],
)
```